# Briefing for a pilot: what to settle before the first customer links

You are about to invite pilot customers to an OAuth app that uses linked billing, the beta Claude Platform OAuth feature that charges Claude API requests to a customer's Claude organization. Four points prevent surprises.

**Ask how they pay Anthropic.** Eligibility requires paying Anthropic directly. The link step doesn't screen out everyone: some organizations billed through a cloud marketplace can complete it, after which each request billed to them returns 403 `user_profile_not_billable`. Your side has no view of an organization's status, so the question has to go to the customer.

**Ask whether billing is set up and funded.** A new organization may link first and set up billing later. Until it does, it receives the same 403 `user_profile_not_billable`. An organization with billing in place but no credit when the request arrives receives 402 `linked_organization_spend_limit_reached` instead. Either way, the customer buys credits on the Billing page of the Claude Console. Purchases can take some time to apply, so if either error comes back, try again later.

**Warn heavy users about the ceiling.** Until the app is live, a customer's spend cap can't exceed $50 USD. A pilot customer refused at $50 USD with `linked_organization_spend_limit_reached` stays refused until the next month begins (UTC).

**Don't depend on your own organization as a customer.** A user profile linked to the organization that owns the app works only while the app's status is **Testing**. If Anthropic has limited your organization to billing customers, requests naming that profile outside **Testing** get 403 `linked_billing_required`, and you must bill a customer's profile instead.